Each Claude Platform on AWS workspace has a single AWS region, even though the platform as a whole supports all AWS commercial regions. You create a workspace from the AWS Console, and this comes after account setup is complete. Its ID can then be read in two places: under **Workspaces** in the Claude Console, or in the **Workspaces** section of the service page in the AWS Console.